**Same cached prefix in every request of my Claude batch means every request after the first is a guaranteed hit, right?**

No, that guarantee doesn't exist. Requests in the Message Batches API are processed asynchronously and concurrently, and because of that, prompt cache hits are best-effort only. Marking shared content with `cache_control` gives a batch the potential to cost less and process faster, but it doesn't promise that outcome for any given request. Typical hit rates run from 30 percent to 98 percent, depending on traffic patterns. You can improve the odds with identical `cache_control` blocks, as much shared cached content as possible, and a steady stream of requests.